A release engineer wants Claude to start working when another pipeline finishes or when an outside service sends a signal, with no person typing a comment. She looks for a sign that Anthropic intended to support this in its GitHub integration.

The beta roadmap of the Claude Code GitHub Action, ROADMAP.md in anthropics/claude-code-action, planned "Support for workflow_dispatch and repository_dispatch events" on its path to `v1.0`. The goal was to dispatch Claude on events triggered via API, either from other workflows or from other services. Both of her cases fit that description: the finished pipeline is another workflow, and the outside system is another service. The two event names to look for are `workflow_dispatch` and `repository_dispatch`. The item was a plan, and the roadmap said it was subject to change based on user feedback and development priorities.